**Conciseness instruction for Claude Opus 5**

A short conciseness instruction in the prompt is an effective way to shorten Claude Opus 5 responses, which by default run longer than those of prior Opus models. This example is written for a user-facing multi-turn product:

```text
Keep responses focused, brief, and concise. Keep disclaimers and caveats short, and spend most of the response on the main answer. When asked to explain something, give a high-level summary unless an in-depth explanation is specifically requested.
```